# Code review: parsing a Claude Messages API response in bash

A pull request adds a bash script that calls the Claude Messages API with cURL, keeps the JSON reply in a variable named `response`, and extracts Claude's answer like this:

```bash
echo "$response" | grep -o '"text":"[^"]*"' | sed 's/"text"://'
```

**Comment 1: replace the regex tools with `jq`.** Neither `grep` nor `sed` should parse Claude API responses. A JSON string may hold any character, so a regular expression breaks on quotes, escapes or multi-line content. The pattern above stops at the first quotation mark, including an escaped one inside the answer. `jq`, a command-line JSON processor, reads fields by structure.

**Comment 2: select blocks by type.** The response's `content` field is an array of blocks, and the text lives in blocks whose `type` is `"text"`. If the script wants the first such block, it should use:

```bash
echo "$response" | jq -r 'first(.content[] | select(.type == "text")).text'
```

To collect every text block, drop `first` and filter the whole array:

```bash
echo "$response" | jq -r '.content[] | select(.type == "text") | .text'
```

Keep `-r` in both commands, since that flag removes the JSON quotes around the printed string.

**Comment 3: read the stop reason.** The description says this script will grow into a tool-use loop, in which Claude requests a tool and the script sends the result back. The field to check in that loop is `stop_reason`, found at the top level of the response:

```bash
stop_reason=$(echo "$response" | jq -r '.stop_reason')
```